**The `s` key in the `/fast` dialog**

`s` became a key in Claude Code's `/fast` dialog with version 2.1.359, released January 5, 2027. The `/fast` dialog controls fast mode, and pressing `s` there turned fast mode on or off for the current session only. It worked in either direction, enabling or disabling, with the change limited to that one session.